**`budget_tokens`: models that answer it with a 400**

`budget_tokens` is the Claude API field that gives extended thinking a fixed token budget. It is removed on Fable / Mythos 5/5.1/5.2, Opus 4.7+ and Sonnet 5+, and a request that includes it gets a 400 from any of them. Claude Haiku 5.5 returns a 400 for it too. All of these models use adaptive thinking instead, which a TypeScript request writes as:

```typescript
thinking: { type: "adaptive" },
```